A Python SDK loop over Claude usage rows doesn't stop after the first page. In this call to the beta Usage and Cost Analytics API, the loop can print more than ten lines:

```python
client = anthropic.Anthropic()

rows = client.beta.organization.analytics.usage.list(
    starting_at="2026-09-01T00:00:00Z",
    ending_at="2026-09-08T00:00:00Z",
    time_bucket_width="1d",
    group_by=["model"],
    limit=10,
)

for row in rows:
    print(row.usage.total_tokens)
```

The SDK, like the `ant` CLI, requests further pages while results are being read. Underneath, each raw response carries `data`, `has_more`, `next_page` and `data_refreshed_at`. The `10` is a page size, which is all that `limit` controls.